**Q: Do I need separate marketplaces to force one plugin on everyone while leaving others optional in Claude Desktop on 3P?**

Not in Claude Desktop 20.3155.0 or later. Set the entry's `installationPreference` to `"by_plugin"`, and list the plugins under `plugins` by their names in `marketplace.json`, in the same letter case:

```json
{
  "source": "github",
  "repo": "acme-corp/claude-plugins",
  "ref": "a1b2c3d4e5f6a7b8c9d0e1f2a3b4c5d6e7f8a9b0",
  "credentialKind": "userGit",
  "installationPreference": "by_plugin",
  "plugins": {
    "deploy-guard": "required",
    "expense-policy": "auto_install",
    "old-reports": "not_available",
    "*": "available"
  }
}
```

The `"*"` key covers every plugin that you don't name. The `plugins` field is valid only with `"by_plugin"`. Update every device first, because earlier versions ignore the whole entry, and don't use `"by_plugin"` in a Claude apps gateway configuration, because the gateway doesn't start with it.